The `between_tools` thinking type goes on the top-level `thinking` of a Claude API request. Server-side fallback, the beta that retries refusals on the models in `fallbacks`, rejects it inside an entry with a 400:

```text
fallbacks.{index}.thinking: `thinking.type` "between_tools" cannot be set on a fallback entry; set it on the top-level `thinking` instead
```

Either move the setting up to the request or choose a different thinking type for that entry.